**I'm nervous about putting Claude Tag on our escalations channel because I thought it would start answering customers directly. Does it?**

It doesn't. Claude Tag can write a customer reply to an escalation, but it does not send that reply. Each draft sits in the escalation's thread in your channel and waits there until a support agent reviews it. The agent then sends it from your support tool. The working pattern is that Claude drafts and a person sends, and the agent should read the draft and open the ticket Claude matched before sending anything.